Just before a fresh `user` message, directly after Claude's reply, is one place to divide a history when older turns will be summarized and newer ones resent verbatim. The point where a previously sent request ended is another. Each of these meets the rule on cut position, which belongs to the conditions for kept thinking. That rule applies to applications that return thinking blocks to a model with preserved thinking while using keep-tail compaction, which the Claude Messages API offers in beta on select models under `compact-2026-09-04`.